**Q: I assemble the `messages` array by hand, no framework. What should I check before pointing it at `claude-mythos-5-2`?**

Test whether your code changes earlier turns, since edits to prior content invalidate the thinking blocks that follow on Claude Mythos 5.2. Run a session against `claude-mythos-5-2` with the `thinking-binding-controls-2026-08-01` beta header and `prefix_mismatch_behavior: "drop_block"`, and log `input_transformations`. Fix every `prefix_binding_mismatch` entry that turns up.

From then on, keep the conversation history append-only, meaning new messages are added at the end and existing ones stay untouched. That discipline has a second benefit: an append-only history keeps the prompt cache warm.